A retired model, meaning one that its platform no longer serves, changes how sampling arguments are handled in an upgrade to the `anthropic` Python SDK 1.x. When a call passes `temperature`, `top_p` or `top_k` and pins such a model, choosing a replacement comes first. The replacement settles the setting's fate. On Claude API version `2023-06-01`, Claude Sonnet 4.6 accepts the parameters, so a needed value can move into `extra_body`. Claude Opus 4.7 and later return a 400 for them, so the value goes away.